A language-learning app asks Claude Sonnet 5.6 to pick A, B or C for each grammar exercise. Reasoning that one letter needs almost no room, the developer plans to carry over the output cap of `1` from an older integration.

That cap, `max_tokens`, covers more than the visible answer. On models where thinking is always on or on by default, thinking tokens count toward it too. Claude Sonnet 5.6, Claude Opus 5.6 and Claude Fable 5.2 always use adaptive thinking, in which Claude determines when and how much to think. Claude Sonnet 5.5 and Claude Haiku 5.5 have it on by default.

On any of these models, set `max_tokens` high enough for the entire response, thinking included, even when the answer is a single character. Keep the visible reply short by asking in the `system` field for only the letter.